**How to set up an exact-match eval with the Anthropic Python SDK**

These steps follow the Claude Cookbook recipe "Building evals" (March 3, 2024). They prepare an eval, a scored test of Claude's outputs, in which Claude must say how many legs an animal has.

**1. Install the package and create a client.** The install line is run in a notebook.

```python
%pip install anthropic
```

```python
from anthropic import Anthropic
client = Anthropic()
MODEL_NAME = "claude-opus-4-8"
```

**2. Write the prompt template.** The function `build_input_prompt` places the variable inside `<animal_statement>` XML tags in an f-string and returns a messages list containing one user turn.

```python
def build_input_prompt(animal_statement):
    user_content = f"""You will be provided a statement about an animal and your job is to determine how many legs that animal has.
Here is the animal statment.
<animal_statement>{animal_statement}</animal_statement>
How many legs does the animal have? Return just the number of legs as an integer and nothing else."""
    messages = [{"role": "user", "content": user_content}]
    return messages
```

The final instruction asks for a bare integer. That design choice lets an exact-match grader, which is simple code comparing two strings, score the result.

**3. Define the dataset.** Each dictionary pairs an input with its golden answer, the reference that the output is compared against.

```python
eval = [
    {"animal_statement": "The animal is a human.", "golden_answer": "2"},
    {"animal_statement": "The animal is a snake.", "golden_answer": "0"},
    {
        "animal_statement": "The fox lost a leg, but then magically grew back the leg he lost and a mysterious extra leg on top of that.",
        "golden_answer": "5",
    },
]
```

A Python list is enough for three questions. In practice the same data might be kept in a jsonl or csv file instead. The golden answers are written as strings such as `"0"`, so they can be compared directly with the text that Claude returns.